Click to view is a feature added in Claude Code 2.1.335. When a file path appears in a reply or in a tool row, clicking it shows the file beside the chat, at the line named. Several conditions must all hold: the session is in fullscreen, it is outside VS Code, it is in a git repository, and the window is 110 columns or wider.